A back-end engineer who rarely writes CSS is styling his first data-review panel for Claude. He has the list of Claude's style names, such as `color-background-primary`, and wrote `background: color-background-primary;` without knowing how the name should appear in a stylesheet.

His panel is an MCP App, an interactive interface inside a Claude conversation. The names are host style tokens, which the host client automatically supplies as CSS custom properties. An MCP App's CSS references a token by putting a double dash in front of its name and wrapping it in `var()`:

```css
.my-app {
  background: var(--color-background-primary);
}

.card {
  border-radius: var(--border-radius-md);
}
```

The same pattern holds across the token families: `font-weight-semibold` becomes `var(--font-weight-semibold)`, and `border-width-regular` becomes `var(--border-width-regular)`. He fixes his rule by adding the dashes and the `var()` wrapper.